**Q: Before I bother our Anthropic rep: what can I rule out myself when the Enterprise Frontier Safeguards card isn't selectable?**

Check the bucket. In the Claude Console, see whether your storage bucket passed **Test setup**. If it passed and the **Enterprise Frontier Safeguards** (EFS, in beta) card still can't be selected, that's the moment to contact your Anthropic account team.

Where you hit the problem matters on Claude Models on Google Cloud (Anthropic managed). If you're in the middle of creating a workspace and your organization has a Legacy Zero Data Retention (ZDR) arrangement, don't create it, because the Console won't let you select the card for an existing workspace on **Legacy ZDR**. Run the bucket check instead.